A formal path for reporting and handling Code of Conduct matters in the Model Context Protocol (MCP) community is targeted for 2027-03-31, and a document on onboarding and mentorship culture is targeted a month later, for 2027-04-30. Both efforts belong to the MCP Governance Working Group, whose charter places them in Planning without a champion assigned. Handling individual Code of Conduct incidents stays outside the group's scope and is done elsewhere.